The Guest Lecture Series: Leadership in Engineering, a webinar series on claude.com, has a defined audience. It is built for engineering leaders whose roles are changing with AI. The series describes that change as reaching from the way these leaders plan roadmaps to the way they make decisions.